The admin panel of a tutoring app has a field where staff type a dollar limit for each homework-help run. The developer forwards the text as entered, `"25.00"`, and the request to start the run is rejected.

The fault is the format. In a Claude Managed Agents session budget, the spend cap set when a session is created, `max_list_cost.amount` is in minor currency units, meaning cents. It must be an integer string greater than 0 with no leading zeros. `"2500"` is $25.00 and `"50"` is fifty cents, while decimal forms such as `"25.00"` are rejected. The value is a string so that no float rounding is ever applied.

The panel should convert dollars to cents before building the Python `budget` value:

```python
budget = {
    "type": "limit",
    "max_list_cost": {"amount": "2500", "currency": "USD"},
}
```

`max_list_cost.currency` takes an uppercase ISO-4217 code, and `USD` is the only supported currency.